A conversation between a platform and its Anthropic account team comes before any departing customer withdraws Anthropic's access to their bucket or key. The platform has the customer hold on to the bucket and any key, with Anthropic's access to each intact. This guidance applies on Claude Platform when deleting the user profile of an Enterprise Frontier Safeguards (EFS) customer.